**Can my app find out why Claude Code wouldn't start?**

*I'm new to the TypeScript Agent SDK. When startup fails, my app just retries in a loop, which often doesn't help. Is there something structured I can read?*

Yes. `SDKResultMessage` has a `startup_failure_reason` field, of type `SDKStartupFailureReason`, that says why Claude Code refused to start. It exists so your application can offer the fix instead of a retry, and it requires Agent SDK v0.3.274 or later.

On a known startup failure, Claude Code writes an `error_during_execution` result before exiting and sets the field there. That result has zeroed totals, and its `errors` array holds the failure message. Values include `proxy_invalid` and `cwd_unavailable`.

To get this result for every value, set `CLAUDE_CODE_STARTUP_FAILURE_RESULTS` to `1` in the `env` option. Otherwise it arrives only for some values.